**Q: I'm an Organization Admin on Claude Platform but sign in with a personal email address. Enough to apply for Enterprise Frontier Safeguards?**

No. Applying for Enterprise Frontier Safeguards (EFS, in beta) on Claude Platform takes a sign-in with a work email address on your company's domain. The role requirement has two parts as well. You need the Organization Admin role in the organization that applies, and you need it in each organization already linked to that one in the Verification Portal, Anthropic's site for applying to programs. The application has to come from an organization, since an individual account can't apply.